**Q: I'm new to the TypeScript Agent SDK and want to define a subagent in code. What's the least I have to fill in?**

Two fields. In `@anthropic-ai/claude-agent-sdk`, a programmatically defined subagent is configured with the `AgentDefinition` type, and only `description` and `prompt` are required. `description` explains in natural language when this agent should be used, and `prompt` is the agent's system prompt. Every other field, such as `tools`, `model` or `maxTurns`, is optional.

A minimal object in the `AgentDefinition` shape looks like this:

```typescript
const reviewer = {
  description: "Use this agent to review code changes for bugs",
  prompt: "You are a careful code reviewer. Report each bug with its location."
};
```